A lab that wants instrument results to flow more easily into a laboratory information management system (LIMS), an electronic lab notebook (ELN) or a data lake benefits from having those results in a standard shape first. Allotrope Simple Model (ASM) JSON and flattened 2D CSV serve that purpose, and the Claude skill that generates both from raw instrument files is Instrument Data to Allotrope.